Every workday begins the same way for Noor, an editor at a small publisher: coffee, then a long stretch of re-reading Slack channels to see what moved. She has tried asking for a summary each morning, but remembering to ask has become one more chore.

When the first part of every morning goes to re-reading channels, Claude Tag's scheduled recap fits better than one-off requests. A single Slack message sets up a rollup, a recurring summary that posts before the day starts. Noor pastes this once in a channel Claude is in:

```text
@Claude every weekday at 9am, post a summary of open threads in this channel and anything that looks like it's waiting on someone.
```

After that she no longer has to ask each day. A one-off recap remains the right tool for occasional gaps, such as a channel skipped for a week.